**Q: Our canned legal replies are scattered everywhere. How does Anthropic's legal plugin want them stored, and what should each one record?**

The legal-response skill (`/legal-response`) in Anthropic's Legal Productivity Plugin says templates should be organized by category and maintained in the team's local settings. Each template has eight parts:

1. **Category**: the type of inquiry it addresses
2. **Template name**: a descriptive identifier
3. **Use case**: when it is appropriate
4. **Escalation triggers**: when it should not be used
5. **Required variables**: information customized for each use
6. **Template body**: the response text with variable placeholders
7. **Follow-up actions**: standard steps after sending the response
8. **Last reviewed date**: when it was last verified for accuracy

The skill looks for templates in local settings such as `legal.local.md` or a templates directory.